@quickdesign/cli v0.1 is the first milestone on the README roadmap of @quickdesign/cli, the command-line interface for QuickDesign, and the roadmap marks it complete. It delivered authentication through browser OAuth with token fallbacks, the `spy` command for querying the Spy Brands competitor ad library, the `image` command for AI image generation, and a Claude Code skill.